`POST https://api.anthropic.com/v1/environments` creates an environment in Claude Managed Agents (beta `managed-agents-2026-04-01`). Its JSON body holds a `name` and a `config` object. In the cURL request below, `config` describes a `cloud` environment named `my-dev-env`, and the nested `networking` object has the type `limited`, with package managers and MCP servers both allowed.

```bash
curl -X POST https://api.anthropic.com/v1/environments \
  -H "Content-Type: application/json" \
  -H "x-api-key: $ANTHROPIC_API_KEY" \
  -H "anthropic-version: 2026-10-21" \
  -H "anthropic-beta: managed-agents-2026-04-01" \
  -d '{
    "name": "my-dev-env",
    "config": {
      "type": "cloud",
      "networking": { "type": "limited", "allow_package_managers": true, "allow_mcp_servers": true }
    }
  }'
```